A cost estimate came out 2.8× too high in one measured Claude cost search because it used token counts from the incumbent, the leading cell, which ran at higher effort than the candidate. Redone with a profile at the candidate's own effort, the estimate flipped and showed the candidate as the cheaper option. Mismatched profiles inflate a candidate by about the effort ratio. The sound method takes the model tier's token prices times measured tokens at the same effort, low for low, and is called projecting from effort-matched billing texture.